**Q: If an email isn't a bill, a lead, a contract or anything like that, inbox-manager simply keeps it, correct?**

Correct. In Anthropic's Small Business plugin, the inbox-manager skill hands off only certain kinds of email: vendor bills and similar items to `ap-processor`, new inquiries to `speed-to-lead`, customer replies about overdue invoices to `invoice-chase`, and attached contracts or agreements to `contract-review`. Scheduling emails are a listed category too, but they stay in inbox-manager, which drafts the reply. Any email that matches none of these categories also stays in inbox-manager and gets triaged normally, without being passed to another skill.